Tokens minted through Workload Identity Federation (WIF), known as federated tokens, act as a service account on Claude Platform and cannot perform every operation open to a token from a user's own login. One excluded area is the organization's admins. With a federated token, a workload cannot invite an admin, change an admin or remove an admin. The exclusion holds for a federated token that carries the `org:admin` scope.